**Design note: making a Claude async tool loop interactive**

Anthropic's Python tutorial loop for async tools on the Messages API sends one user message at the start. It answers slow calls with a running result and sends final output later as late results. A chat application that accepts more messages and reports progress needs three changes.

**Two places to interrupt.** After starting slow work, `claude-opus-5-6` can wait by calling the `wait` tool or by ending its turn, sometimes after saying that the work is running. The loop waits in both situations: it holds the wait call, meaning it leaves it unanswered for a while, or it waits after the turn ends and then carries on. A new message from the user should end the waiting in either place.

**Where user text goes.** The tutorial's results helper looks like this:

```python
def add_results(results: list[ToolResultBlockParam]) -> None:
    if last_results:
        messages.pop()
    for result in results:
        last_results[result["tool_use_id"]] = result
    messages.append({"role": "user", "content": list(last_results.values())})
```

`last_results` holds results that no response has followed yet. The helper assumes that the last message contains only results, and it rebuilds that message from them. The design therefore keeps the user's text in separate storage. The helper constructs each `user` message itself, with the results first and the text after them.

**Progress updates.** A progress update sends new output from a call that hasn't finished. The tutorial's waiting and collecting code deals only with finished calls, so it must be extended to handle new output. The helper also has to distinguish a call's first running result from an update, and `status` can't make that distinction because it is identical in both. When the helper skips an update, the loop retains that output and makes no request.